Before a person publishes an organic brand post on a chosen Mastodon server, the post can be checked for fit with that server's local rules, its culture and its moderation expectations. In the Claude marketplace plugin Mastodon Posts Skills - Automations.app, this pre-publication check is the listed function of the skill mastodon-instance-norms-review.